`agent-sdk-verifier-ts` is the TypeScript verifier agent of Anthropic's Agent SDK Development Plugin. Given a TypeScript application built on the Claude Agent SDK, it checks eight areas: SDK installation and version, TypeScript configuration (`tsconfig.json`), correct SDK usage and patterns, type safety and imports, agent initialization and configuration, environment and security (`.env`, API keys), error handling and functionality, and documentation completeness.